**How Claude Code processes a `<claude-code-hint />` line**

The `<claude-code-hint />` tag, which a CLI writes to stderr to recommend its official-marketplace plugin, is handled by Claude Code itself rather than by the model. Claude Code removes the line from Bash and PowerShell tool output before the model sees that output, then shows the user a one-time prompt to install the plugin. Removal happens even when the tag's `v` (protocol version) or `type` (hint kind) attribute holds a value that Claude Code doesn't recognize.